The env file and session file of a deployed scheduled reviewer sit in a service directory that the agent should never read. In the Claude Cookbook's Python Claude Agent SDK recipe, the repository-confining hook denies such reads, and the companion script blocks them a second time, independently of the hook. That extra block appears only if the caller passes `service_dir` to `review_options`, which the notebook does not do. It takes the form of a `disallowed_tools` rule, `Read(/{service_dir}/**)`, on the `ClaudeAgentOptions` object.